A product lead designing a history and sociology tutor finds that her prototype's answers are correct but cold, and she wonders how other tutoring companies chose a model. Solvely.ai faced the same choice, and its team was first drawn to Claude for its language capabilities. Dr. Nick Yuan, Solvely's co-founder and AI Lead, put it this way: "When you talk to some other models, it's rigorous but feels more like a chatbot. Claude feels very personalized—like you're actually talking to someone." He tied this to her very subject area, saying Claude's communication style is "super important for social science and humanities tutoring," because those questions require helping students grasp concepts in a more humanized way. This is Yuan's assessment, and his remark names no particular Claude version.